According to the icd10-cm-skill in Anthropic's Claude for Healthcare plugin, a complication or subtype must be linked by the clinician and not assembled from data. Lab values, vitals and imaging findings do not by themselves make a complication codable. An elevated A1c does not establish "T2DM with hyperglycemia", and an echo finding does not establish the heart-failure subtype, unless the clinician's own assessment states it. The skill says to code from the assessment wording, and to code the condition unspecified if the assessment names it without the complication.